Reasoning quality, low latency and user control were the criteria behind one no-code company's choice among multiple model providers. Its AI Engineering Lead, Zachary Tessler, said reasoning quality "helps a user decompose complex and potentially ambiguous requests into discrete actions that address their query." Latency mattered because users build apps in real time. Control meant that the agent shows its plan and nothing is applied until the user approves. On those criteria, Bubble chose Claude.